When a customized Claude plugin will keep changing and teammates need a way to look for newer versions, hosting it on GitHub fits. Colleagues can check for updates after each push you make. The arrangement requires a repo that has been set up as a marketplace: the plugin folder goes into that repo, and each teammate first adds the marketplace and then picks the plugin from it.